A parks department supervisor learns that a planner on her team is retiring at the end of the month. The planner did much of his trail-mapping research with Claude in the browser, before the agency switched to the desktop app, and the supervisor assumes IT can retrieve those conversations after he has gone.

IT can't. Conversations from Claude for Government Web, the retired web app, come across only through the Claude for Government Web import, and only the user can run it, after signing in with their work account. Administrators have no way to export those conversations. For that reason, agencies should have people import before they leave. The supervisor should ask the planner to sign in to an up-to-date Claude Desktop with his work account and run the import before his last day.